**Q: I assumed that once AI could write code quickly, non-programmers could already ship apps. Wasn't code generation the whole problem Replit had to solve?**

No. Anthropic's Replit case study says AI made writing code faster for developers while the rest of software development stayed roughly where it was. Setting up environments, configuring deployments, debugging across files and managing infrastructure all remained out of reach for someone with no engineering background. To close the gap between an idea and a working application, Replit needed an AI agent that could own the entire development cycle: designing schemas, writing frontend and backend code, testing, and fixing its own bugs while a non-technical user described the goal in plain English. That called for a model with the reasoning depth to hold a complex project in working memory for hours at a time.